# The monthly recap in the Claude apps

The monthly recap is a page in the Claude apps that describes how a person has been using Claude. It covers the topics they spent time on, the times when they tend to reach for Claude, and places where they might try something new. The recap is designed to reflect these patterns back without judgment, and it leaves the person to decide what, if anything, to change.

## Who has it

People on Free, Pro, Max, and Ultra plans can see a recap on the web, in Claude Desktop, and in Claude for iOS and Android. Team and Enterprise plans do not include it. Geography is not a limit, since the recap is offered in every region where Claude is. Two other conditions matter: memory must be turned on for the recap to appear, and the feature is rolling out gradually, so an eligible user may not have it yet.

## How it describes the period

A short headline and paragraph come first. This opening summary names the actual work and themes from the user's conversations instead of giving generic praise.

The section titled "Your time with Claude" deals with timing and volume. It has three headline stats: the most active day, the peak hour, and the total number of conversations. A daily activity chart below them shows how conversations were spread across the period.

Subject matter is handled in "What you used Claude for." This is a proportional breakdown of the themes and topics that the user brought to Claude, and each entry has a short description and a percentage. Someone who wants to know when they use Claude reads the stats and the chart, while someone who wants to know what share went to each theme reads the breakdown.